The Claude customer case study on Vega, an agentic cyber defense platform, gives three customer examples. At a leading cybersecurity company, Vega uncovered a live malware infection that signature-based tools had missed. An investment banking firm ran a proof of value and decided to replace its legacy security information and event management (SIEM) platform with Vega. A Fortune 500 technology manufacturer brought Vega in to monitor a large-scale Claude Code deployment for AI agent-specific risks such as prompt-based privilege escalation and unauthorized MCP installations.